**Local first, production second**

Getting one tunnel to work on your own machine is the recommended step before any production configuration if MCP tunnels are new to you. These tunnels, a research preview on Claude Platform, let Claude reach Model Context Protocol (MCP) servers in a private network. The local route pairs a sample MCP server with Docker Compose, and it is known as the quickstart.